**Status of the Claude 1 model IDs**

Claude 1 had four model IDs covered by the same retirement: `claude-1.0`, `claude-1.1`, `claude-1.2` and `claude-1.3`. Each was retired on November 6, 2024, the date for Anthropic-operated platforms such as the Claude API, and a retired model no longer serves requests. Anthropic names one recommended replacement for all four, `claude-haiku-4-5-20251001`. The version number makes no difference: `claude-1.0` and `claude-1.3` share the retirement date and the replacement.